A warning logged by Go SDK v1, for example when `option.WithAPIKey` and `option.WithProfile` were both given to `anthropic.NewClient`, no longer exists in v2 of the Anthropic SDK (Claude API version `2026-10-21`). With nothing left to silence, the option that suppressed it now behaves exactly like `option.WithConfig` and has been marked deprecated. That option is `option.WithConfigQuiet`.